**Q: I'm new to OAuth and building my first Claude connector. My MCP server lives at `https://your-server.example.com/mcp`, not at the root of the domain. Does that change which URL I should check for the protected resource metadata?**

Yes. When the MCP endpoint URL includes a path component, you append that path to the well-known path. For an endpoint at `https://your-server.example.com/mcp`, the path is `/.well-known/oauth-protected-resource/mcp`. Protected resource metadata is the RFC 9728 document that Claude reads during OAuth discovery, before it connects to a server that requires authentication. Check it from a public network:

```bash
curl -i https://your-server.example.com/.well-known/oauth-protected-resource/mcp
```

The response should be `200` with valid JSON. Note the order: `/mcp` comes after the well-known segment.